An organization that wants to monitor Claude usage, audit it, and satisfy compliance requirements with its own tooling should look at the Claude Compliance API. The organization's tools retrieve the data programmatically: chat data, file content, and activity feed events. This option is offered to Claude Platform customers in Claude chats and to Enterprise plan organizations, while those on dedicated government deployments such as Claude for Government use a separate Compliance API.